**Before I write my own history-trimming logic for a coding agent on Claude, is there a built-in feature I should reach for first?**

Start with server-side compaction. On the Claude API it is the primary context management strategy for agentic workflows and long-running conversations. The need arises because standard API behavior preserves earlier turns in full: user messages, Claude's responses and tool results all accumulate in the context window, which holds all the text the model can reference while responding. A coding agent that keeps working will eventually approach that limit, even on a model with a 1M-token window, and server-side compaction is the feature meant for that situation.